Linked-customer management is the part of Claude Platform OAuth linked billing that begins once customers have linked their Claude organizations to your app. It runs in two places, the Claude Console and your own back end. It covers seeing a customer's usage, unlinking them, linking them again, and moving them to another organization or off their API key. The whole feature is a Beta Service, meaning prerelease software: endpoints, parameters and behavior can change during the beta, and it might not be suitable for production use.